Seconds or minutes? If a custom tool for the Claude Messages API returns within seconds, give Claude an ordinary result, since sending it later usually adds another request and response. If the tool needs minutes, as builds, test runs and jobs on other systems do, answer the call right away and deliver the outcome once it exists. That second approach is async tools, a stable feature on select models such as Claude Haiku 5.5.